**Who can connect a gateway, cloud role, or authorization server to Claude Tag**

An admin who tries to set up a federated connection and sees "This needs full Claude Tag management permission. Ask an organization owner." is using an account that can't make the change. This happens to channel managers and to admins whose Claude Tag permission is limited to specific channels. An organization Owner, or an admin holding full Claude Tag management permission, has to make the connection from their own account. They do it in admin settings, under **Claude Tag** in the sidebar, on the page named **Federated agent access**.